For a week, a game developer's automation script has slept for five minutes and hoped the tests were done. The script is an MCP client of `claude mcp serve`, which exposes Claude Code's tools, and it runs tests in the background. He kept waiting for a completion signal that never arrives: Claude Code adds no closing line to a background command's output file and doesn't notify the client when the command ends.

He has to create the marker himself by appending an `echo` of a fixed string to the `command` value:

```bash
npm test; echo DONE
```

The script then watches the output file named in the result's `backgroundOutputPath` field, available on Claude Code v2.1.295 or later. Once `DONE` appears in that file, the command has finished. Without such a string, nothing marks the end.